A lower `effort` level is the recommended setting for Claude Agent SDK agents whose tasks are simple and well scoped, such as listing files or running a single grep. The `effort` option governs how much reasoning Claude applies, and reducing it cuts both cost and latency. Its lowest level, `"low"`, gives minimal reasoning and fast responses. Not all models support the parameter. In Python:

```python
options = ClaudeAgentOptions(effort="low")
```